**Static Brand Guidelines and the Problem brand.ai Set Out to Solve**

A brand book is a static set of guidelines, traditionally produced by an agency, that teams and partners follow to keep a brand consistent. Brand.ai, a small professional services company in North America, was built on the view that this format no longer fits how brands operate. Its brand management platform runs on the Claude Platform and converts fixed guidelines into dynamic "brand engines" that hold a brand steady across touchpoints, meaning the many places where people encounter it.

The company's co-founders describe two separate weaknesses in the older approach. The first is speed. Chelsey Susin Kantor recalled that at her previous company the wait for an agency's brand book lasted almost two years. During that period, she said, "exhausted teams worked around the clock across time zones, armed with nothing but a logo and a name," trying to keep some thread of consistency.

The second weakness is fit. Michael Carter argued that "Today's brands exist as a massive mosaic of digital touch points, different narratives, and experiences that can't be contained in a static guideline document." Kantor described the effect on marketing teams: lacking the time to do better, they adopt a culture of "it's good enough" and remain in a cycle of managing brand compliance when they could be growing their brands.

Anthropic's case study of brand.ai reports a large change on the speed problem. With Claude, creating and rolling out brand guidelines dropped from 24 months to days. Agency onboarding, which had taken months, was also shortened to days.